**ZDR and `role: "system"` entries inside `messages`: eligible, yes or no?**

Yes, with one qualifier. These entries are called mid-conversation system messages, and they are eligible for zero data retention (ZDR). Restrictions apply to Covered Models, so eligibility isn't unconditional across every Claude model.

The feature is a request-shape capability of the Claude Messages API: you append a system-role message to the conversation where a new instruction should begin, rather than editing the top-level `system` field. That message passes through the standard inference path, and nothing is stored server-side once the response is returned. The feature is stable on supported models.